**I've debated for years and facts aren't my problem. My problem is opponents who change the subject or pull out a sob story. Can Claude train me for that?**

Claude can simulate the tactics opponents use to derail arguments, including emotional appeals, false equivalencies and moving goalposts. It can also show you how to redirect without appearing defensive or dismissive. Describe the tactic you expect and ask to rehearse it. For instance, tell Claude that your opponent pivots to emotional stories when the data doesn't support them, ask it to answer your evidence with a compelling anecdote, and then have it show how to acknowledge the story while returning to the actual question without seeming cold.